A developer building a recipe-suggestion app in C# wants to watch her calls to the Claude API go by in the terminal while she works. So far she has wrapped each call in a stopwatch and a print statement.

The Anthropic C# SDK emits OpenTelemetry spans, where a span is a record of one operation in a trace. To collect them, she registers a tracer provider that subscribes to the SDK's source name, `com.anthropic.sdk.csharp*`, and attaches an exporter. The console exporter prints each span to the console, which matches her goal:

```csharp
using Anthropic;
using OpenTelemetry;
using OpenTelemetry.Trace;

using var tracerProvider = Sdk.CreateTracerProviderBuilder()
    .AddSource("com.anthropic.sdk.csharp*")
    .AddConsoleExporter()
    .Build();

AnthropicClient client = new();
```

The client is built with a plain `new()`. The provider needs to be registered before the first call that she wants traced.